**Remote and local MCP servers for Claude**

A remote MCP (Model Context Protocol) server runs on infrastructure the developer hosts and is reachable over the internet. Claude connects to it from every Claude app, and it is the recommended kind for a directory listing. A local MCP server runs on the user's own computer instead. To deliver a local server for the Claude desktop app, the developer packages it as a desktop extension with MCPB.